Every single call from a staging deployment at a pet insurance comparison site comes back as a 400 `invalid_request_error`, while production reads Claude activity without trouble. The difference turns out to be a config template: staging fills in the version header from a variable that nobody set, so the value goes out blank.

The Compliance API requires the `anthropic-version` header on every request, and its value must be an available API version, such as `2026-10-21`. When the value is empty, or names a version that isn't available, every endpoint returns a 400 `invalid_request_error`. The fix is to give staging a valid value:

```bash
curl --fail-with-body -sS \
  "https://api.anthropic.com/v1/compliance/activities?limit=1" \
  -H "x-api-key: $ANTHROPIC_COMPLIANCE_ACCESS_KEY" \
  -H "anthropic-version: 2026-10-21"
```

Dropping the header is no solution, since some endpoints also return a 400 when it is missing.